**Attaching a CMEK key to a Claude Platform workspace is irreversible**

Attaching a key is the step that puts a customer-managed encryption key (CMEK), such as one held in Azure Key Vault, to use for a Claude Platform workspace. It can't be undone. After attachment, the key can neither be removed from that workspace nor exchanged for a different key. Deleting the key has a further consequence: Anthropic can't recover the data that the key protects.